**Does Claude have to call a tool every time it needs data from my MCP server?**

No. MCP (Model Context Protocol) has a second mechanism called resources. A resource is data that an MCP server exposes so that it can be included directly in a prompt, with no tool call needed to reach the information. Your application reads the resource through its MCP client and places the content in the prompt it sends. This makes resources a more efficient way to provide context to AI models like Claude: the information is already in the prompt when the model starts working. A document such as `report.pdf`, exposed by the server as a resource, can be added to the prompt this way.